**Versine plugin: who decides what Claude may do, and where is that set?**

You decide, and you set it in the Versine app. Versine's listing on the Claude marketplace says that users choose what Claude may do through fine-grained permissions, configured from the app settings.

These permissions sit alongside a second control. Versine, which lets you send, request and split money with friends from within Claude, also states that nothing leaves your account until you review it and approve it with your passkey in the Versine app. The permissions determine which things Claude may do, while the passkey approval applies to money leaving the account. The plugin's tool list also includes one named `get_permissions`.